An on-call engineer at a ticketing company notices that her fixing agent sits idle while Sentry's root cause analysis runs. That analysis is Seer, and Seer alone can take five minutes. The Sentry autofix quickstart in anthropics/claude-quickstarts describes a Seer webhooks extension: subscribe the Sentry integration to the `seer` resource, start the Claude Managed Agents session on `seer.root_cause_completed`, and pass `data.root_cause` in the kickoff message. The agent then begins from Seer's finished analysis instead of waiting on it.

Two conditions apply. The delivery must pass the same signature check in `src/app.ts` before anything reads it. Seer's text must also be fenced in the kickoff as untrusted data, the way `kickoff()` fences the issue title, because it is derived from error data that outsiders can write.